With Cowork on your machine, or a third-party provider in Claude Desktop, a variable such as `HTTPS_PROXY` or `NODE_EXTRA_CA_CERTS` has no effect if it is set at the repository level. In sessions like these the Desktop app manages the provider connection. Whenever the app manages that connection, Claude Code disregards proxy and TLS variables that come from repository settings.